**Q: I'm new to Anthropic's Small Business plugin. Can its hiring skill get an offer letter into DocuSign for me, or do I have to do that part myself?**

It can, on one condition. The job-post-builder skill, part of the Small Business plugin in the GitHub repository anthropics/knowledge-work-plugins, works in numbered phases, and routing the offer letter to DocuSign is Phase 6. That phase runs only if you chose DocuSign back in Phase 1. When it does run, the skill uses Claude in Chrome to drive the DocuSign user interface, so the business owner does not have to operate DocuSign manually. If you did not pick DocuSign in Phase 1, the DocuSign routing step does not apply.